The technical lead of a tutoring startup is choosing a model for a study helper. Students will ask about their course readings, and she wants each answer tied to the passage that supports it. Before committing, she checks which models offered that ability when it launched.

Anthropic's announcement of Citations, dated June 23, 2025, named two: the new Claude 3.5 Sonnet and Claude 3.5 Haiku. Citations is the API feature through which Claude gives detailed references to the exact sentences and passages it uses from documents that the user provides. At launch, then, her study helper could have been built on either of those models. Anthropic directed developers who wanted to start using Citations to its documentation.